Finding out how much native coin an address holds, which ERC-20/721/1155 tokens it has transferred, and what normal, internal or token-transfer transactions appear in its history are lookups Claude can run for any address. Among the tools behind them are these four:

```
get_native_balance
get_token_transfers
get_transactions
get_internal_transactions
```

All four belong to the Etherscan connector in the Claude marketplace, which covers 60+ EVM chains.